A startup founder is sketching a system in which AI agents will write and change code, and his co-founder suggests they get it working first and think about protection against attacks shortly before launch.

That ordering runs against the fourth of four 2026 priorities in Anthropic's 2026 Agentic Coding Trends Report. The report calls for embedding security architecture as a part of agentic system design from the earliest stages. An agentic system is one built around AI agents that carry out work such as writing code. Two points in the wording settle the founders' question: security architecture is a part of the design itself, and it belongs there from the earliest stages. The report lists this as an area demanding immediate attention from organizations planning their 2026 priorities, so following it means putting security into the first sketches.